Foundation 365 and Foundation Finance are two capabilities of the Litera connector for Claude. With Foundation 365, users list clients, search matters, and understand relationships. Foundation Finance covers money questions: users can ask about collections, billing, and other financial data. Neither comes with the connector alone, since each requires the matching Litera Foundation product.